The Claude Enterprise Analytics API's request quota is an organization-level rate limit whose default is 60 requests per minute. One allowance covers every endpoint in the API, so a call for user activity and a call for a cost report draw from the same 60. The limit is not applied per key. An organization whose use case needs a higher rate should contact its Anthropic account team to discuss adjusting the limit.